A DevOps lead at a game studio is moving a Claude-powered localization job into production. Each service currently holds the monitoring vendor's token, and the final traces of a run sometimes never arrive.

The Claude Python SDK's spans (beta) go through the standard OpenTelemetry pipeline, and three practices apply in production. First, she places an OpenTelemetry Collector between her services and the vendor. The Collector is a vendor-neutral proxy that batches, retries, redacts and fans spans out to one or more backends, so application code never holds vendor credentials. Second, she uses `BatchSpanProcessor` instead of `SimpleSpanProcessor`. Third, on exit she shuts down `provider`, the OpenTelemetry provider her code registered, so the last batch flushes:

```python
provider.shutdown()
```

Services reach the Collector through `OTEL_EXPORTER_OTLP_ENDPOINT`, and a local one listens by default at `http://localhost:4318`.